**"Invalid access token, does not contain scopes"**

"Invalid access token, does not contain scopes" is an error that can arise with the Zoom Team Chat API. Scopes are the permissions attached to an OAuth token. The troubleshooting guide in the partner-built Zoom plugin, part of Anthropic's knowledge-work-plugins repository, gives three steps. Add the scope in the Zoom Marketplace. Ensure that the user re-authorizes after scope changes. Confirm that the user token is the one being used for Team Chat API calls.